Claude Security, Anthropic's product that scans codebases with Claude Mythos 5.1, puts every finding through an adversarial verification pass. In this pass, Claude challenges its own results before surfacing them to the team. Anthropic says the outcome is that more real issues get reported and fewer false positives, meaning reported problems that are not real vulnerabilities, waste analyst time.